`"storage_bucket"` is an update type found in the `updates` array of the Claude Compliance API activity `platform_google_managed_project_data_controls_updated`, listed by `GET /v1/compliance/activities`. It signals that the Cloud Storage bucket configured for the region changed. The values are project numbers: `previous_value` is the number of the Google Cloud project that holds the old bucket, and `current_value` is the number of the project that holds the new one. They are equal when both buckets are in one project.